**Q: If the part of Anthropic's test selection service that records results runs 20 minutes late, does it really matter?**

It can matter a great deal. In Anthropic's service, a "listener" records results from every CI run and a "selector" uses that history to choose tests for pull requests. Sachin Malhotra wrote in September 2026 that 20 minutes of listener lag can translate into tens of thousands of test updates not being applied to the selector. He listed three consequences:

- If a bad change gets merged, a test starts failing for everyone else, causing multiple unnecessary investigations.
- If a dependency starts flaking, flaky reds (intermittent failures) start blocking merges.
- If a test is fixed or newly added, it won't run until the listener catches up, which risks a regression.